`claude.trackingSwitchedOn`, the random identifier Claude for Word stores in a document while it has Track Changes turned on for a batch of suggestions, can outlive the batch. If the pane closes first, or Word does not turn Track Changes off, the value stays until the pane next opens in that document with write access, and the add-in then removes it. The add-in also turns Track Changes off, but only if the pane runs in the same browser profile, the document is at the same path or URL, and the batch started less than 10 minutes earlier.